A district curriculum coordinator supports both second-grade and eleventh-grade science teachers and wants to know whether their plans will be laid out alike. With Anthropic's `k12-lesson-plan-creation` skill, science lesson plans in all grade bands share the same seven sections, in this order:

1. At a glance
2. Three-dimensional learning targets
3. Unit storyline context
4. Vocabulary
5. Anticipated student ideas & misconceptions
6. Lesson sequence
7. If you adapt this lesson

The skill's grade bands are K–2, 3–5, 6–8 and 9–12. The phases inside the Lesson sequence follow the band, so a grades 3–5 lesson includes Claim-Evidence-Reasoning Writing while a grades 9–12 lesson includes a Science-Society Connection. The seven headings stay the same, which lets the coordinator find the same kind of information in the same place in either plan.